# Decision guide: which computer toolset calls should a person approve?

The Anthropic TypeScript SDK's beta computer toolset (`computer_toolset_20260801`) accepts a `confirm` callback that is asked before each call runs. Deciding what it escalates matters because on-screen content steers the model: a page, document or message may try to make it type into the wrong window or take a consequential step. Work through these questions.

**Is the desktop a throwaway machine?** If it is anything else, gating consequential actions with `confirm` is one of three things to do before running your driver. The other two are isolating the desktop and treating the screen as untrusted.

**Can a terminal, a run dialog or a launcher get focus?** In any of those, typed text is executed as a command. Put `type`, `key` and `hold_key` behind approval.

**Are you relying on disabled keyboard tools instead?** That leaves a gap. Your driver still receives the `text` attached to a click, scroll or drag, and that value is able to press any key. Escalate such calls alongside the keyboard tools.

**Does the desktop hold applications that can send, pay or delete?** Then clicks need a human approver too. The callback is given the tool name and its input, for instance `left_click` at `[640, 360]`. It cannot see what that click does on the screen.

| Situation | Send to a person |
|---|---|
| Terminal, run dialog or launcher may be focused | Typing and key calls |
| Click, scroll or drag carries `text` | That call |
| Apps can send, pay or delete | Clicks as well |